A file written by one shell command is still there for the next, as long as your application keeps the same bash session alive. This persistence is what makes multistep automation possible with the bash tool on the Claude API. In a three-call task, Claude's tool inputs could be an install, a file creation, and a run:

```text
1. {"command": "pip install requests"}
2. {"command": "cat > fetch_joke.py << 'EOF'\nimport requests\nresponse = requests.get('https://official-joke-api.appspot.com/random_joke')\njoke = response.json()\nprint(f\"Setup: {joke['setup']}\")\nprint(f\"Punchline: {joke['punchline']}\")\nEOF"}
3. {"command": "python fetch_joke.py"}
```

Call 3 executes the `fetch_joke.py` script that the heredoc in call 2 created.